**Surely agent transcripts need their own credential. How do I request a separate key for Cowork and Claude Code sessions in the Claude Compliance API?**

There is nothing to request if your integration already calls the chat, file, or project endpoints. The session endpoints use the same Compliance Access Key and the same `read:compliance_user_data` scope, so adding transcript retrieval takes no new key, scope, setting, or client update.

Point the existing credential at `/v1/compliance/apps/sessions/local` for sessions on users' machines and `/v1/compliance/apps/sessions/remote` for sessions in the cloud. Two limits still apply: only Claude Enterprise organizations can use these endpoints, and an Admin API key (`sk-ant-admin01-...`) gets 403 Forbidden from both families.